The WorkOS **ID token signing algorithm** setting belongs to WorkOS, even though the Claude Console has a setting with the same name. It sits under **Advanced settings** on the OIDC connection, and choosing ES256 there lets WorkOS accept ES256-signed ID tokens from Sign in with Claude (beta). Spring Security reaches the same result differently: for OAuth 2.0 login, the developer configures a resolver that returns ES256 as the expected algorithm.